Hannah, a junior analyst who writes scripts with Claude Code, notices that her sessions now show up in the Claude app on her phone without her doing anything. She wonders whether her manager or her teammates see the same list and can type into her terminal session.

What she is seeing is Remote Control auto-connect. Remote Control lets claude.ai/code and the Claude mobile app reach a Claude Code session running on her computer, and auto-connect starts that connection whenever an interactive session begins. The connection signs in with Hannah's own claude.ai account. A session started this way is listed only in the Claude apps of her account, and auto-connect gives nobody else access to it. She can review the behavior by running `/config` and looking at **Enable Remote Control for all sessions**.